**What goes in `match.claims` for a GitHub Actions federation rule on the Claude API?**

Put in whatever singles out the workload: the repository, its owner, the branch or environment, and the event that triggered the run. Where a claim holds an ID, pick it over one that holds a name, since a name can be taken by someone else once the original is renamed or deleted. For GitHub Actions, `repository_id` identifies the repository. This block from an `anthropic_federation_rule` in Anthropic's Terraform provider covers pushes to `main`:

```hcl
match = {
  claims = {
    repository_id       = var.github_repository_id
    repository_owner_id = var.github_repository_owner_id
    ref                 = "refs/heads/main"
    event_name          = "push"
  }
}
```

Both variables are strings holding numeric IDs. `gh api repos/example-org/research-agents --jq '.id, .owner.id'`, run with your own repository's full name, prints the repository's ID and then the owner's.